**Exact quotes that do not add output tokens**

Developers who prompt Claude to write out direct quotes might see cost savings by moving to the citations feature of the Messages API. The reason is that each citation object already includes the exact passage from the document, and that passage is not counted toward output tokens. An application can show the passage to users so they can verify a claim. The field that carries it is named `cited_text`.